After telling Claude Haiku 5.5 to stop reasoning first, the author of a command-line helper for writing commit messages considers deleting the effort setting, assuming it no longer does anything.

It still does. On the Claude Messages API, turning off thinking changes how the response begins: Claude starts its answer or its first tool call right away, and the response has no reasoning blocks. Effort continues to apply to the text and to the tool calls, so it remains a setting worth choosing for the commit messages and for any tool the helper exposes.

For Claude Haiku 5.5 the off setting is `thinking={"type": "disabled"}` in the Python SDK, and it works only at `high` effort or lower. Claude Sonnet 5.5 has the same effort limit but uses `"between_tools"`, where progress updates still arrive as thinking blocks.